Marisol administers Claude Enterprise for a logistics company. Her manager wants one overview of every collection of Claude Plugins in use, including the ones employees set up for themselves, and so far she has been asking around by email.

The Claude API's List Plugin Marketplaces endpoint answers this directly. A plugin marketplace is the place where Plugins live, and `GET /v1/organizations/plugin_marketplaces` returns both the organization's own marketplaces and its members' personal ones, ordered newest first.

```bash
curl https://api.anthropic.com/v1/organizations/plugin_marketplaces \
    -H 'anthropic-version: 2026-10-21' \
    -H "Authorization: Bearer $ANTHROPIC_API_KEY"
```

An Admin API key with the `read:plugins` scope is one of the credentials it accepts. The endpoint belongs to the Plugins API, which is open to Claude Enterprise organizations only. Claude Platform (Claude Console) organizations and organizations with HIPAA readiness enabled cannot use it.